# Retry behavior in the Anthropic PHP SDK

Some Claude API failures are retried by the Anthropic PHP SDK without any code on your part. The default allows up to two retries, so a request gets three attempts in all.

## Which errors are retried

The retried errors are connection errors, timeouts, 408 Request Timeout, 409 Conflict, 429 Too Many Requests, and 5xx server errors. A response can override this status-based rule. When it carries an `x-should-retry` header, whose value is `true` or `false`, the SDK obeys the header instead of the status.

## The pause between attempts

The SDK waits before trying again. It uses the duration given by the `retry-after` header, or else a short exponential backoff, meaning a delay that grows from attempt to attempt.

## Changing the number of retries

The `maxRetries` request option controls the count. Given to the `Client` constructor, it becomes the default for all requests. Given to a single call, it applies to that request. A value of `0` disables retries.

```php
use Anthropic\Messages\Model;
use Anthropic\RequestOptions;

$client = new Client(requestOptions: RequestOptions::with(maxRetries: 0));

$result = $client->messages->create(
    maxTokens: 1024,
    messages: [['role' => 'user', 'content' => 'Hello, Claude']],
    model: Model::CLAUDE_OPUS_5_6,
    requestOptions: RequestOptions::with(maxRetries: 5),
);
```

In this code the client has retries off by default, while the one `create` call allows up to five.

## How failures surface

Errors reach application code as exceptions. The SDK throws a subclass of `Anthropic\Core\Exceptions\APIException` in two situations: it can't connect to the API, or the API returns an error response with a 4xx or 5xx status.